**Handling a messy new reference file in the fraud skill**

A greppable CSV and a uniform ingest are the two reasons for cleaning a messy reference file before loading it in the anthropics/healthcare fraud-detection skill. The preferred method is a `preprocess` step that writes out a clean CSV, not a growing list of `read_csv` options. A file that already has a clean header skips all this and gets a single entry:

```
ingest:{table, glob}
```

This guidance comes from the skill's `scripts/CLAUDE.md` file.